**Five mistaken assumptions about the Compliance API**

*"Enabling it today exposes last year's activity."* The Activity Feed, the Compliance API's record of organization events, goes back no further than the moment the API was first enabled. Older activity is not filled in afterward. Organizations enrolled in Access Transparency are a partial exception: Access Transparency events get recorded while the Compliance API is off, so some can be older than enablement.

*"It returns the prompts that our backend sends with an API key."* The chat, message, file and session endpoints serve only Claude Enterprise content. For Claude Console workloads, and for Claude API workloads authenticated with an API key, the Activity Feed shows administrative and resource events, while prompt text and model responses stay unavailable. The one exception is a flagged message returned by the Safety Cases API.

*"A local transcript is a log of the user's computer."* Transcripts of local sessions (those on users' machines) show what Claude was asked to do and what it returned. They do not show what occurred on the device. Local and remote (cloud) transcripts alike hold user prompts as `text` blocks, text-only assistant responses, and tool calls with their results. Thinking blocks are in neither.

*"Each `user` message in a remote transcript was typed by someone."* Some are not from a person, and remote transcripts also leave out some messages that Claude received.

*"All products are covered at the same maturity."* The session endpoints are stable for Cowork, Claude Code and Claude for Microsoft 365 sessions. Beta coverage applies to Claude Science, Claude in Chrome, Claude Tag, the new projects experience, and the Claude add-ins for Google Docs, Google Sheets and Google Slides.